Priya runs the cloud infrastructure for a small logistics company, and all of it sits on Microsoft's cloud. She uses Claude every day and wonders whether there is a ready-made way to link it to her cloud environment, so that she does not have to build a bridge herself.

The Claude marketplace lists a plugin for this called Azure MCP Server, at claude.com/marketplace/plugins/azure-mcp-server. Its listing describes it in one line: "Provides Model Context Protocol (MCP) integration and tooling for Azure." MCP stands for Model Context Protocol, whose specification is published at modelcontextprotocol.io, and the plugin supplies both the integration and the tools for Azure under that protocol. To get it, Priya opens the listing page and selects the "Add to Claude" link, which opens in a new tab.